Suppose a finance analyst needs Claude API spending split by workspace, including traffic that ran in the organization's default workspace. That traffic appears under the default workspace's own `wrkspc_` ID, the same value that the `anthropic-workspace-id` response header carries for those requests, so it can be matched like any other workspace's rows. The Claude Platform tool that produces this per-workspace breakdown of usage and costs is the Usage and Cost Analytics API.